Commenting @claude on a review finding closes the loop on a pull request, provided GitHub Actions has already been set up and configured. The alternative is to fix the finding by hand and push. Such findings come from an automated review pass that a managed multi-agent service runs on PRs in enabled repos. That service is Code Review, which was in research preview when Delba de Oliveira described it for Claude Code users on July 22, 2026.